Samir administers Slack for a small analytics firm. An analyst asks him where to put the key for the company's reporting service so that Claude can fetch numbers in their channel. On her laptop the key simply sits in her shell environment, where Claude Code picks it up.

With Claude Tag, Anthropic's Slack app, that route is closed, because sessions run in a sandbox that can't read anyone's machine. An admin provisions secrets and API keys as channel connections, each of which holds one service's credentials. Samir should add the reporting service as a connection for the analysts' channel. The credentials are then added to requests at the network layer, outside the sandbox. He shouldn't store the key as an environment variable, since those values are readable in every session on the environment.